"Set it up once and forget it" was the plan at a ski resort, where a developer connected Claude Enterprise to an MCP server holding lift maintenance logs. He intends to add more of the resort's systems next season and has scheduled no upkeep.

That plan misses two properties of MCP tunnels in Claude Enterprise, the feature that reaches your MCP servers through a tunnel stack making outbound connections. First, a tunnel's credentials have fixed lifetimes: its tokens and certificates expire. The tokens include setup tokens, which the `setup` component runs with, and connect tokens. Second, maximums apply to tunnels. Before expanding, he should look up Anthropic's published credential lifetimes and maximums for Claude Enterprise tunnels, compare his expansion plan against the maximums, and track the expiry date of each token and certificate so that renewals happen in time.